**Thinking about setting effort to `low` everywhere on Claude Sonnet 5.6. What do I give up?**

Three behaviors change at that level. Claude Sonnet 5.6 thinks less overall, it can skip thinking entirely on simpler requests, and it checks its work less. The last one is the cost to weigh before applying the setting to every call.

```python
output_config={"effort": "low"}
```

Effort is the only request parameter that controls how much this model thinks, and `low` is the recommended starting point for code that previously ran without thinking. It isn't an off switch, though. The model can skip thinking on a simple request, but it may still think, so leave room in `max_tokens` and keep handling `thinking` blocks in responses.